After months of tuning prompts for Claude Sonnet 4.6, a team behind a concert ticket price tracker doesn't want to change models. Still, polling each venue with its own tool call and model turn is slow, and they assume that a scripted approach requires a newer generation.

It doesn't. Programmatic tool calling, where Claude writes code that calls your tools in a code execution container, supports five Claude 4.x models: Claude Opus 4.8, Opus 4.7, Opus 4.6, Opus 4.5 and Sonnet 4.6. All five are supported on each of the four platforms: the Claude API, Claude Platform on AWS, Claude Models on Google Cloud (Anthropic managed), and Microsoft Foundry (hosted on Anthropic). Claude Haiku 4.5 is not supported.

The team keeps Claude Sonnet 4.6 and adds the code execution tool, version `code_execution_20260120` or later, to its Messages API requests.